To find out which member, which Claude product, or which model accounted for usage and estimated spend on particular dates, an organization owner needs figures for hand-picked days, not a preset window. In the Claude government organization admin portal, that view is the **Breakdown** tab of the **Analytics** page. The tab is in beta, and it offers all three groupings: member, product, and model.